Priya, a backend engineer, picked `v` as her hold-to-talk key in the Claude Code CLI because it was easy to remember. Now stray `v` characters land in her prompt each time she presses and holds it.

The cause is how hold mode in Claude Code voice dictation works. It detects a held key through key-repeat, and during the warmup before recording begins, a bare letter types into the prompt. For the `voice:pushToTalk` binding in hold mode, `Space` works, and a modifier combination such as `meta+k` starts recording on the first keypress with no warmup. If Priya moves to tap mode (`/voice tap`), there is no warmup and most keys are usable.

Her second idea, `Caps Lock`, fails in either mode. Some keys never reach terminal applications and can't be bound, and binding `Caps Lock` shows an error.